An operations lead at a mid-sized publisher is tired of hunting for one answer across chat threads, shared drives and the wiki. She wants @claude to search all of them at once, and her engineer asks what the company's search backend has to support.

The enterprise-search plugin in Anthropic's GitHub repository anthropics/claude-tag-plugins fits the need. It lets @claude search across all connected sources, read documents and submit relevance feedback. Its enterprise-search skill uses three endpoints of the Glean Client REST API:

```
POST /rest/api/v1/search
POST /rest/api/v1/getdocuments
POST /rest/api/v1/feedback
```

The first returns ranked results, the second fetches full documents by ID, and the third reports actions on results so the ranker can learn. Glean's full Client API has many more endpoints, including chat, collections, people and autocomplete. Glean-compatible backends may not implement those, so the engineer should not count on them there.